The joint confirm is the confirming eval test that decides how an eval-driven Claude cost-reduction search ends. It has gates, the pass criteria that the configuration must meet. If the confirm passes them, the configuration ships. If it fails, the team honestly reports the best gated configuration, meaning the best one that met its gates. A failure is not grounds for running a new search on the confirm's data.